Cover letters from a Claude-powered job-application helper are delivered as Word documents. After an eval run, the developer sees a small download control under each answer where he expected the letter, and he starts checking his paths for typos.

The paths are fine. In the `/claude-api hillclimb` workflow, the full report viewer doesn't preview Office documents. A docx or pptx is attached with kind `file`:

```json
{"role":"assistant","content":"...","attachments":[{"kind":"file","ref":"v1/out/case_5.docx"}]}
```

It then shows as a download chip, as does any kind that the viewer doesn't render. In-place display covers `image`, `svg`, `html`, `pdf`, `json` and `text` only. Reviewers download the letter to read it. If an on-screen preview is essential, the route is to edit `ArtifactView` in `report/frontend/atoms.jsx` and rebuild via `frontend/scripts/build.sh`, though those frontend sources are not extracted with the claude-api skill.